A journalist covering fintech is drafting a piece on whether AI-assisted development produces real output or only impressive demos. She needs a volume figure from a named company, with its time frame.

Anthropic's customer case study on etoro, which covers the trading platform's 2026 work with Claude, supplies one. It reported that since February, etoro had delivered more than 450 features and 6,000 major code changes. The case study gives that count at the end of an account of 2026, the year in which etoro rebuilt its mobile app on React Native, launched the etoro Edge desktop platform for active traders, and ran more than 20 internal agents built on Claude Code. In her article she can cite the two numbers, 450-plus features and 6,000 major code changes, as counted from February and reported in the case study.